Harbor staff at a small marina consult an assistant about berth rules a couple of times an hour. To keep the long rulebook prompt stored for reuse, the C# developer built a timer that sends Claude a dummy question every few minutes.

Prompt caching in the Claude C# SDK lets the request choose the lifetime directly. `CacheControlEphemeral`, the object that marks content for caching, has an optional `Ttl` (time to live) property with two values, `Ttl.Ttl5m` for five minutes and `Ttl.Ttl1h` for one hour. The short form is `new() { Ttl = Ttl.Ttl1h }`. For gaps of about half an hour, the one-hour value fits:

```csharp
System = new List<TextBlockParam> {
    new() {
        Text = berthRules,
        CacheControl = new CacheControlEphemeral { Ttl = Ttl.Ttl1h },
    },
},
```

`Type` needs no assignment, because the class sets it to `"ephemeral"` automatically.